For Qt C++/QML code review, QML coding, or Qt C++/QML code documentation, the Claude marketplace carries a plugin of agentic engineering skills aimed at Qt software development. Because those skills rely on AI, they can produce errors, and the plugin's listing tells users: "Always double-check the output carefully." The plugin that offers these skills is called Qt Development Skills.